**Resumable Messages and interrupted blocks**

Resumable Messages, a beta feature of the Claude API, takes care of any block that a pause cuts in two. A block is one item of a response, such as a `text` block. The API replays the incomplete block when the client resumes the turn with its resumption token. As soon as that block completes, it shows up in `content` holding everything written for it in every request of the turn. Client code never joins two parts of a block.